**Q: Our dispatcher uses the Managed Agents work poller to start one sandbox per session, then goes straight back for the next item. Which poller setting matters for this design?**

Set `auto_stop` to false (TypeScript: `autoStop`; Go: `AutoStop`). Left at its default of true, the poller posts a stop signal for a work item once your loop body finishes with it. In your design, the loop body finishes right after the launch, not when the session's work ends. The off value is `False` in Python, `false` in TypeScript, and `param.NewOpt(false)` in Go.

The worker inside the sandbox must then post the stop when the session's work ends. Both `ant beta:worker run`, the CLI command that handles one claimed session and exits, and `EnvironmentWorker`'s `handle_item()` do this. Managed Agents is in beta.